One key authenticates the client, the queue polling and the item handling in a Python worker that a webhook wakes for self-hosted Claude Managed Agents. It goes to `anthropic.AsyncAnthropic(auth_token=environment_key)`, then to `client.beta.environments.work.poller(...)` as `environment_key=`, and again to `handle_item(...)` under that same keyword. The poller and the handler also need to know which environment they serve, so both receive `environment_id=`. The worker reads the key from the environment variable `ANTHROPIC_ENVIRONMENT_KEY` and the ID from `ANTHROPIC_ENVIRONMENT_ID`.